**`userPluginMarketplacesEnabled` and `userPluginUploadsEnabled` in Claude Desktop**

Both keys are `boolean` managed configuration settings that Claude Desktop added in v1.37937.0 on 2026-08-25. `userPluginMarketplacesEnabled` decides whether user-added plugin marketplaces are allowed, and `userPluginUploadsEnabled` decides whether user-added plugins are allowed. The MDM key names (for plist or registry deployment) carry over unchanged to JSON configuration, where the two keys are placed under `plugins`.

```json
{
  "plugins": {
    "userPluginMarketplacesEnabled": "<boolean>",
    "userPluginUploadsEnabled": "<boolean>"
  }
}
```